When run with `--comment` on a pull request where issues were found, `/code-review` from Anthropic's code-review plugin (anthropics/claude-plugins-official) first has Claude list all the comments it plans to leave. That list is for Claude's own check and is not posted anywhere. The inline comments are then created with the MCP tool `mcp__github_inline_comment__create_inline_comment`, called with `confirmed: true`. Only one comment is allowed per unique issue, and each issue must be cited and linked, for example with a link to the CLAUDE.md it refers to.